**First time wiring this up: I've allowlisted our issue tracker's MCP host, but it uses OAuth. What's supposed to hold the tokens in self-hosted Claude Managed Agents?**

A vault. In Claude Managed Agents, vaults store the credentials that Model Context Protocol (MCP) servers require for authentication. For OAuth, put the tokens in an `mcp_oauth` vault credential.

A self-hosted server has two requirements for storing and refreshing them. It refuses the credential unless it has an encryption key or a secret manager; the Kubernetes and Docker Compose installs set the encryption key. It also needs the token endpoint's exact hostname in `mcp.allowed_hostnames`. Without that entry, your server can't refresh the access token, and the agent loses access once the token expires.